**What `allowManagedModsOnly` refuses**

When `allowManagedModsOnly` is set in Claude Code managed settings, the built-in guard (a policy mod that loads before any mod a user installs) refuses three kinds of mods: a mod in a plugin that only the user enabled, a mod loaded with the `--plugin-dir` flag, and a mod that Claude wrote during a session. A mod here means a plugin that runs code inside Claude Code.